A first-time open-source contributor fixes a small bug in a hand-written helper of the anthropic-sdk-ruby repository and finds a matching type file in one directory but none in the other. She wonders whether she has to create the missing one. The repository's CLAUDE.md notes that not every hand-written helper has all three surfaces yet: Ruby with YARD docs in `lib/`, Sorbet signatures in `rbi/` and RBS signatures in `sig/`. It asks contributors to update whichever of these exist for the thing they touch.

The rule is stricter for anything new. A new public helper gets all three surfaces. When she writes them, the two signature formats differ in one respect: `.rbi` files repeat the YARD prose from `lib/`, while `.rbs` files carry none. A changed doc comment therefore has a copy in `rbi/` and no copy in `sig/`.